Leaving workflow settings out of a `multiagent_20261001` block does not switch the feature off: in Claude Managed Agents (beta), dynamic workflows, which process many-piece work in workflow runs, default to on. Two situations call for opting out, namely a user who does not want workflows and a user who asked for the agent's cost to stay low. In other cases, state the choice openly and tell the agent in its `system` prompt which tasks should start a run. Both choices are made through the `workflows` member, set to `{"type": "enabled"}` or `{"type": "disabled"}`.